A corporate associate is tired of rewriting long instructions to an AI tool and wishes the software would ask him what it needs. Harvey's Workflows product is built around that idea. Niko Grupen, Harvey's Head of Applied AI, said Harvey is "taking complex legal tasks and turning them into end-to-end, interactive journeys." Instead of wrestling with natural-language prompts, the user engages with a Harvey agent that guides the process. The agent proactively asks for input, asks follow-up questions, handles the heavy lifting behind the scenes, and surfaces intermediate work product for review. Harvey customers can select Claude models in Workflows, and Anthropic's case study on Harvey calls the product particularly well suited to Claude's instruction-following capabilities and ripe for customization.